Running a script, starting a database or calling a familiar shell tool can often happen with no installation step when an agent works in Claude Managed Agents (beta). The reason is that cloud sandboxes include common language runtimes, databases and command-line tools from the start. These preinstalled runtimes are listed in full in the Cloud sandbox reference, which is the place to check for a specific tool.